**Q: I have working AWS credentials and also a Bedrock API key in my environment. Surely the Anthropic Terraform provider just ignores the one it doesn't need?**

It doesn't ignore the key. Claude Managed Agents on Amazon Bedrock doesn't accept an Amazon Bedrock API key, and the provider stops whenever `AWS_BEARER_TOKEN_BEDROCK` is set. Remove the variable before you run Terraform:

```bash
unset AWS_BEARER_TOKEN_BEDROCK
```

Authentication on `platform = "bedrock"` works by request signing. The provider signs with AWS credentials taken from the default AWS credential provider chain, or from the profile you name in the `aws_profile` argument. Those credentials must belong to the account in `aws_account_id`, or the provider stops for that reason too.